A rejection from the analytics platform is reported, not worked around. Dropping a position, merging holdings, swapping in an unnamed proxy or nudging a weight to get the save through are all off limits. Claude passes on the platform's message, leaves the analytics out and retains the holdings data from Step 1. Should the platform refuse a single account and not the whole household, the advisor may choose to omit that account, with the total visibly adjusted, and have the remainder analyzed. Anthropic's Claude for Financial Advisors plugin specifies this in portfolio-rebalance-review.